**How to install the language server for Claude Code's csharp-lsp plugin**

The csharp-lsp plugin is a C# language server plugin for Claude Code. Its README gives instructions for installing csharp-ls, the language server, and these steps follow them.

1. **Check the requirement.** The plugin requires .NET SDK 6.0 or later. If the machine has no SDK, or has a version older than 6.0, the README's download link is https://dotnet.microsoft.com/download.

2. **Install csharp-ls as a .NET tool.** This is the method that the README marks as recommended. The `--global` flag makes it a global tool install:

```bash
dotnet tool install --global csharp-ls
```

3. **On macOS, use Homebrew instead if preferred.** Homebrew is offered as an alternative route, labeled for macOS:

```bash
brew install csharp-ls
```

Steps 2 and 3 are two ways of installing the same server. In both commands the package name is `csharp-ls`, without the final "p" that appears in the plugin name csharp-lsp.

4. **Confirm that the project's files are covered.** The plugin's supported extension is `.cs`, and no other extension is listed. Files ending in `.cs` are the ones for which the plugin supplies its code intelligence and diagnostics.